`Anthropic(...)`, the synchronous client constructor of the Anthropic Python SDK, can configure a custom endpoint and a proxy in a single call. The two URLs go to different objects. `base_url`, the server address, is given to `Anthropic` itself. `proxy` is given to `DefaultHttpxClient`, and that object is then passed as `http_client`.

```python
from anthropic import Anthropic, DefaultHttpxClient

client = Anthropic(
    base_url="http://my.test.server.example.com:8083",
    http_client=DefaultHttpxClient(proxy="http://my.test.proxy.example.com"),
)
```